Interleaved thinking, Claude Platform's thinking between tool calls, is illustrated by a made-up question: will product MUG-7 sell out before a reorder lands? `get_record` returns a stock of 140 and weekly sales of 20, 35 and 61. With the feature, Claude notes that sales are climbing, so an average would be too low. It looks up supplier SUP-2, finds a 2-week lead time, reasons that such growth needs more than 140 units, and predicts a likely sell-out in week two. Thinking once, Claude calls SUP-2 immediately and says stock should last.